A new hire on a support-automation team signs in through the company's identity provider. He tries to look up which agents exist, then tries to make his own, and Amazon Bedrock refuses both calls. He files a ticket with the cloud administrator.

The administrator can explain that this is expected in Claude Managed Agents on Amazon Bedrock (beta). For a caller signed in through an identity provider (`person_actor`), Amazon Bedrock can refuse every agent operation, create agent and list agents among them. Such a caller also cannot name a role, so his sessions need an agent that has an `execution_identity`, the IAM role the session will run as. Only a caller that signs in as an IAM role can create that agent and hand over its ID. The new hire then sends only that ID in `agent` when calling `POST /anthropic/v1/sessions`, omitting `execution_identity` and `role_arn`.